Comparing three apartments, a rental-search assistant receives a reply from Claude with three separate lookup requests. The developer's first draft adds a new user message for each answer.

In the Anthropic Java SDK's beta tool-use flow, all results go back in one user message, with one `tool_result` for each `tool_use` block. Build them as a `List<BetaContentBlockParam>`:

```java
List<BetaContentBlockParam> toolResults = response.content().stream()
    .flatMap(contentBlock -> contentBlock.toolUse().stream())
    .map(toolUseBlock -> BetaContentBlockParam.ofToolResult(BetaToolResultBlockParam.builder()
        .toolUseId(toolUseBlock.id())
        .contentAsJson(callTool(toolUseBlock))
        .build()))
    .toList();

createParamsBuilder
    .addMessage(response)
    .addUserMessageOfContentBlockParams(toolResults);
```

`response` is Claude's `BetaMessage`, `createParamsBuilder` is the beta `MessageCreateParams.Builder`, and `callTool` is the app's own method that runs a lookup and returns a result object. `toolUseId(toolUseBlock.id())` labels each result with the ID of the call it answers, and `contentAsJson` carries the result. For three lookups, the list has three entries inside a single message.